`events.send()` submits client events to a Claude Managed Agents session (in TypeScript, `client.beta.sessions.events.send`), and its return value is one typical means of linking an optimistic message to the server-assigned `event.id`. An optimistic message is one the application renders locally before the server's echo arrives. FIFO ordering, matching first sent to first echoed, is the other typical means. How the mapping is done is specific to each application.